Andrew Qu, Vercel's Chief of Software, advises teams that are starting with skills to pick something they do often and encode it. His example is a new front-end page that needs authentication and a header from somewhere else. The skill captures what to lay out, what to reuse, what to reference and how data fetching works. As a lower-lift option, Qu suggests finding skills for the team's stack on a registry like skills.sh, including Anthropic's official front-end design skill.